**We build a product on the Claude API and some customers want to pay for their own usage. Can a request be charged to them rather than to us?**

Yes, with the `billing_policy` body parameter of the beta Messages API (`POST /v1/messages`), which declares which organization is billed. Name the user profile in the `anthropic-user-profile-id` header and send:

```json
{"billing_policy": {"type": "billing_policy", "bill_to": "user_profile"}}
```

The customer behind that user profile is then billed instead of your organization. Two conditions apply: the customer must have linked an Anthropic organization to the profile, and must have allowed your organization to bill it. If either is missing, the request is rejected; the charge does not fall back to you. Message Batches does not currently support this option.